Kenji in corporate finance has a finished Word report and a board meeting on Monday, and the directors expect slides. He has been pasting paragraphs into a deck one at a time. Claude for Financial Services can create PowerPoint slide decks for investment committees and boards, and it can convert PDF or Word documents into PowerPoint files. Kenji can give Claude the Word report and ask for it as a PowerPoint presentation for the board. One limitation matters if his company uses an elaborate branded deck: PowerPoint creation in Claude for Financial Services has limited support for complex templates and formatting, so Kenji should allow time to check how the slides look before Monday.